Every morning Tomás, a freelance developer building a Zoom Team Chat bot for a bicycle shop, restarts his tools and finds that the public address for his local server is different from yesterday's. He is tired of editing his code to match.

The address comes from ngrok, which gives a local server a public URL. According to the Team Chat troubleshooting guide in the partner-built Zoom plugin for Claude (anthropics/knowledge-work-plugins), a URL that changes on every restart is how ngrok's free plan behaves.

The guide offers two remedies. One is an ngrok auth token for persistent URLs, which is paid. The other is to read the webhook URL from an environment variable, so that Tomás changes a setting instead of the code:

```javascript
const WEBHOOK_URL = process.env.WEBHOOK_URL || 'https://YOUR_PUBLIC_WEBHOOK_URL/webhook';
```